**How do I get live events from a Managed Agents session in Java? Polling feels wrong.**

Stream them. The Anthropic Java SDK delivers the events of a Claude Managed Agents session over server-sent events (SSE) through `streamStreaming`, which takes the session ID and sits under the `client.beta()` namespace. Open it in a try-with-resources block:

```java
try (var stream = client.beta().sessions().events().streamStreaming(session.id())) {
    for (var event : stream) {
        // inspect each event here
    }
}
```

Here `client` is the object returned by `AnthropicOkHttpClient.fromEnv()`, and `session` is a session you have already created. The `for` loop directly over `stream` needs Java SDK 3.3.0 or later. Only events that happen after the stream opens arrive on it, so open it before sending your message.